**The timetable exists, just in the wrong place**

A school scheduling service had Claude work out a term timetable. The command output shows it was saved as `/tmp/timetable.xlsx`, but no file ID came back, and the developer is about to repeat the whole request.

Repeating it is unnecessary. Claude's code execution tool returns only files left at the top level of `$OUTPUT_DIR`; anything saved elsewhere stays inside the sandboxed container. Reusing that container and asking for a copy retrieves it. With the Python SDK, where `first` is the earlier response:

```python
followup = client.messages.create(
    model="claude-opus-5-6",
    max_tokens=4096,
    container=first.container.id,
    messages=[{
        "role": "user",
        "content": "Copy /tmp/timetable.xlsx into $OUTPUT_DIR and list the directory in the same command",
    }],
    tools=[{"type": "code_execution_20250825", "name": "code_execution"}],
)
```

The file's `file_id` then appears in the Bash result's `content` list. This works only while the container is alive: a request that references an expired container returns an error.